An IT manager named Kwame has been asked to approve a tool that connects Claude to his company's Salesforce data. His review form has two blanks that he cannot fill yet: the release status of the product and the place where its technical details are written down.

The listing in the Claude marketplace supplies both. The Salesforce Headless 360 MCP Server is a Beta Service, and the plugin's title on the page reads "Salesforce - Beta." Its developer documentation is at this address:

https://developer.salesforce.com/docs/platform/hosted-mcp-servers/guide/headless-360-mcp.html

Kwame can write "Beta Service" in the first blank and that URL in the second. The listing is brief, covering what knowledge workers and builders can do and naming four tools, and it points to the developer documentation for anyone who wants to learn more about the Salesforce Headless 360 MCP Server.